**Code review: a nightly job that records Claude spend**

The job under review calls the Cost API, the cost half of the legacy Usage and Cost API for Claude Console organizations. It authenticates with a Console Admin API key and stores the result of one request:

```bash
curl "https://api.anthropic.com/v1/organizations/cost_report?\
starting_at=2025-01-01T00:00:00Z&\
ending_at=2025-01-31T00:00:00Z&\
group_by[]=workspace_id&\
group_by[]=description" \
  -H "anthropic-version: 2026-10-21" \
  -H "x-api-key: $ANTHROPIC_ADMIN_KEY" > costs.json
```

The request is well formed. The comments below concern how the job treats the response.

**Comment 1: units.** The loader writes each cost into a column labeled "dollars". Costs from `/v1/organizations/cost_report` are USD, but they arrive as decimal strings in the lowest unit, cents. A value of `"1250"` means $12.50, so the loader overstates spend a hundredfold until it divides by 100.

**Comment 2: only one page is read.** When a response contains `"has_more": true`, further results remain. Send the same request again with the response's `next_page` value in the `page` query parameter, and stop when `has_more` is `false`. The usage endpoint, `/v1/organizations/usage_report/messages`, pages the same way.

**Comment 3: the latest day is marked final.** A UTC day shows up in cost data only once that day is over, and the newest day returned can still be incomplete. The job should fetch that day again on its next run and overwrite the stored row.

**Comment 4: the hourly option.** The ticket attached to this change asks for hourly costs. The Cost API offers daily (`1d`) buckets and nothing finer, for token usage, web search and code execution costs alike.

**Comment 5: future work.** This API is legacy. Any new integration should use the Usage and Cost Analytics API, which is in beta.